A member reports that an old, unlabeled Office file was refused, and another that a damaged document was. Under the beta file checks of Claude Enterprise Inference hooks, both refusals fit an AI security server that denies uploads whose Microsoft Purview label couldn't be read. The same rule stops encrypted newer Office files and PDFs needing a password or key when no label is readable, plus files that are unreadable for other reasons. Switching to allow opens a gap, since someone can trigger the outcome deliberately. The `sensitivity_labels.type` value behind this choice is `unreadable`.